How much can I give right now? A member of Daffy, the donor-advised fund that serves as a single account for giving, can put that question to Claude, and can also ask for the fund's balance, the way it is invested and its performance so far. These answers come through Daffy MCP, the Daffy plugin listed in the Claude marketplace.